A cleanup script at an e-commerce copywriting service disconnects lapsed merchants from Claude billing and logs "unlinked" whenever the status is 200. An engineer notices the same log line for an ID with a typo in it.

The revocation endpoint of Claude Platform OAuth (beta), `https://auth.claude.com/v1/oauth/revoke`, reports its result in the body. It returns HTTP 200 with the IDs of the connections that this request ended:

```json
{
  "revoked_connection_ids": ["ocon_01HV9Z"]
}
```

The script should read `revoked_connection_ids` instead of relying on the status. An empty list has three possible causes: the token or ID is unknown or belongs to another app, the connection had already ended, or the request ended a token but no connection. The response doesn't say which applies. A typo and a repeated disconnect look identical, so the log should record an empty list as "no connection ended by this request."